**We use ChemDraw and BioDesign alongside Signals. I assumed Revvity Signals AI for Claude only drew on Signals itself. Is that right?**

That assumption is too narrow. According to the Revvity Signals AI listing in the Claude marketplace, the Signals AI MCP Server "combines foundation-model reasoning with trusted scientific intelligence from Signals, ChemDraw, BioDesign and related scientific systems." Two things are paired there: the reasoning of a foundation model, and scientific information from several systems. ChemDraw and BioDesign are named explicitly alongside Signals, and the phrase "related scientific systems" extends the set without listing the others by name.